A freelance mobile developer, Tomás, is signed in to Claude Code with his own claude.ai account. A client asks him to work through their LLM gateway, the service that forwards Claude Code requests to a model provider, and gives him a credential for it. His plan is to log out of claude.ai first so that the two don't get mixed in the same request.

Logging out isn't needed for that purpose. When a gateway credential variable or `apiKeyHelper` is active, Claude Code leaves the saved claude.ai login on the machine but does not send it with the requests that carry the gateway credential.

The condition is that the credential is actually active. If Tomás sets only `ANTHROPIC_BASE_URL`, with no gateway credential or company sign-in, requests go through the client's gateway using his saved claude.ai login as the active credential.